Traces from a language-tutoring app stopped reaching the team's dashboard overnight. The on-call developer starts searching through proxy logs to learn what went wrong.

The Claude Console offers a quicker answer. The Claude API sends OpenTelemetry spans to *destinations*, the configured OTLP endpoints of an observability platform, and the Console's **Delivery** column shows the state of each one. Two states carry details that appear on hover:

- **Failing** means the last delivery failed. Hovering over the word displays the last error, such as a timeout or an HTTP status.
- **Disabled** means the destination doesn't receive spans. Hovering reveals why. The API disables a destination when the endpoint sends a `3xx` redirect or when all deliveries fail for 24 hours.

The displayed state can be up to a minute late, so the developer allows for that delay when reading it.